**Q: I'm new to the Claude Agent SDK. My agent sends the same big system prompt again and again. What do I have to set up so it isn't charged in full each time?**

Nothing is required. The Claude Agent SDK, in both TypeScript and Python, uses prompt caching automatically to reduce costs on repeated content, and you don't need to configure it. You can see it working in the usage data: `cache_creation_input_tokens` counts tokens written to new cache entries, and `cache_read_input_tokens` counts tokens read from existing ones at a reduced rate.

Cache entries do expire. With an API key, your own turns default to a 5-minute lifetime, so sessions spaced further apart pay full input price again unless you request a 1-hour lifetime with `ENABLE_PROMPT_CACHING_1H`.